# Briefing: Code with Claude San Francisco, May 6, 2026

**The event.** Code with Claude San Francisco was an Anthropic event held in San Francisco, CA, on May 6, 2026.

**The keynote.** Six speakers, all from Anthropic, are credited with the opening keynote: Ami Vora, Dianne Penn, Angela Jiang, Katelyn Lesse, Cat Wu and Boris Cherny.

**The conversation session.** A separate session carried the title "A conversation with Dario Amodei & Daniela Amodei." Its title names two people, but three took part, because Ami Vora joined Dario Amodei and Daniela Amodei. The event page gives Anthropic as the affiliation of all three. Vora therefore appears in both the keynote and the conversation.

**After the event.** Once the day had ended, Anthropic posted recordings of the talks at claude.com/code-with-claude/san-francisco. The page announces, "That's a wrap on SF. Watch the recordings and catch everything you missed." It offers 19 recordings in total, and it invites viewers to "Pick a track and watch the talks, as fresh as the day they were presented." The opening keynote and the conversation with Dario Amodei and Daniela Amodei both appear among the recordings listed there, each with its speakers' names and affiliations.